# Choosing a Zoom Linux sample to start from

Zoom maintains two official sample repositories for the Meeting SDK on Linux, its C++ SDK for headless meeting bots. The Zoom plugin's `meeting-sdk/linux` skill, a partner-built skill in Anthropic's knowledge-work-plugins repository, describes both, and its descriptions help match a sample to a project.

**Start from the Raw Recording Sample** (zoom/meetingsdk-linux-raw-recording-sample) when you want to study how raw media moves through a bot. It is written in a traditional C++ style and configured with a config.txt file. It shows the complete raw data workflow, how PulseAudio is set up, and Docker support for multiple Linux distributions.

**Start from the Headless Sample** (zoom/meetingsdk-headless-linux-sample) when transcription or AI is the goal. Its configuration is TOML-based, and it comes with a CLI and Docker Compose. It demonstrates AssemblyAI integration, Anthropic AI and production-ready config management.

Two of the skill's bot designs overlap with what the Headless Sample shows:

- A **transcription bot** joins the meeting, calls `StartRawRecording`, subscribes to audio, streams that audio to AssemblyAI or Whisper, and produces a real-time transcript. The sample's AssemblyAI integration covers one of those two services.
- An **AI meeting assistant** joins, transcribes as the meeting happens, applies AI analysis, pulls out action items and writes a summary. The sample's use of Anthropic AI relates to the analysis stage.